**`rbacGroups.retrieve` and `rbacGroups.delete` for Claude Code managed settings**

In the Anthropic TypeScript SDK, the beta methods `retrieve` and `delete` on `client.beta.organization.claudeCode.managedSettings.rbacGroups` act on one RBAC (role-based access control) group's Claude Code managed settings. Both take `rbacGroupID` and a params object and use the path /v1/organizations/claude_code/managed_settings/rbac_groups/{rbac_group_id}. `retrieve` sends GET and returns `BetaClaudeCodeRBACGroupManagedSettings`. `delete` sends DELETE and returns `BetaDeletedClaudeCodeRBACGroupManagedSettings`.

```typescript
const found = await client.beta.organization.claudeCode.managedSettings.rbacGroups.retrieve(rbacGroupID, { ...params });
const removed = await client.beta.organization.claudeCode.managedSettings.rbacGroups.delete(rbacGroupID, { ...params });
```